# Troubleshooting: the Champion kit page in the Claude Code docs has only a summary and a link

**Symptom.** An engineer opens https://code.claude.com/docs/en/champion-kit expecting a full guide to promoting Claude Code among coworkers. The page shows a title, a one-sentence description and a link, with no playbook text below them.

**Cause.** Nothing has failed to load. The Champion kit is hosted on a different site, claude.dev, and the page in the Claude Code docs points readers there.

**Fix.** Follow the link on the docs page, or open the kit's own address in a browser:

```
https://claude.dev/champion-kit/
```

When passing the kit to another engineer, sending this claude.dev address takes that person straight to the playbook.

**Confirm that it is the resource you were looking for.** The Champion kit is written for engineers who make the case for Claude Code within their own organization, and it takes the form of a playbook for that internal advocacy. Three topics make up its scope:

1. What to share about Claude Code.
2. How to respond when people ask questions.
3. How to increase Claude Code adoption on your team.

An engineer who is deciding what to send to teammates, preparing to field their questions, or trying to bring more of the team onto Claude Code is the reader that the kit on claude.dev addresses.